**Can I stop Claude from reading our confidential Microsoft 365 files even though our staff have access to them?**

Yes, sensitivity label blocking, a beta for Enterprise plans, does this. An Owner or Primary Owner connects a Microsoft Entra tenant (one per Claude organization) and picks Microsoft Purview sensitivity labels from a list. Claude then doesn't work with content carrying those labels in the Microsoft 365 connector or in Claude for Excel, PowerPoint, Word, and Outlook. The restriction applies to Claude even when the person asking can normally open the file, and it leaves everyone's Microsoft 365 permissions unchanged. Some files and surfaces aren't covered, so keep your organization's own access controls in place and don't treat label blocking as a replacement for them.